`CONNECTORS.md` is the file that the Common Room plugin points to for customization. It gives details on two topics: the calendar connector, and how tool references work. The plugin is partner-built and lives in the `anthropics/knowledge-work-plugins` GitHub repository. Its calendar connector is optional and enables automatic meeting lookup in the `call-prep` and `weekly-prep-brief` skills.